**Should I queue custom tool calls until the session idles?** *That's how I planned to handle them while following dynamic workflow runs in Claude Managed Agents (beta), using the Python SDK.*

Answer an `agent.custom_tool_use` event whose `evaluated_permission` is `allow` as soon as it arrives. This branch goes in your `match event.type` block, and `call_tool()` is your own function that returns text:

```python
case "agent.custom_tool_use" if event.evaluated_permission == "allow":
    result = call_tool(event.name, event.input)
    try:
        client.beta.sessions.events.send(
            session.id,
            events=[{
                "type": "user.custom_tool_result",
                "custom_tool_use_id": event.id,
                "content": [{"type": "text", "text": result}],
            }],
        )
    except anthropic.BadRequestError as error:
        print(f"Answer to {event.name} refused: {error.message}")
```

The server can refuse the answer with a 400, for instance when it has already archived the thread that made the call. Log the refusal and keep reading the stream. Calls with any other `evaluated_permission` value need different handling.